**I'm new to this. We have a Managed Agents deployment that runs on a schedule on Claude Models on Google Cloud (Anthropic managed), and it's still firing after we revoked its creator's access. How do I turn it off?**

Pause the deployment or archive it; either action stops it. What you're seeing is expected behavior on this platform. A deployment has its creator's access checked when it is created, and it doesn't re-check that access on each scheduled run. Removing `roles/claude.user` from the person or service account that set it up therefore has no effect on the schedule. If there is also a session running right now that you want to end, handle that directly: send it a `user.interrupt` event by itself, and archive or delete it once it is `idle`.